"Never delete files" and "ask for approval before deleting files" mean different things to Claude Fable 5.2. The model takes an instruction containing "never" as absolute, so the first wording forbids deletion outright. The second wording leaves the model responsible for deleting files while requiring sign-off first. Any exception a developer intends has to be written into the instruction explicitly.

```text
ask for approval before deleting files
```